A hotel-concierge service retries refused requests on a second Claude model with the refusal's token, and it meets two 400 errors in one afternoon. Both come from fallback credit, the Claude Platform beta (`fallback-credit-2026-07-01`) that credits a retry for what the first model read from its cache. Both are solved by deleting something from the retry.

```text
fallback_credit_token: {fields} must be omitted from the retry to redeem the token
```

Here `{fields}` stands for a list of settings that the refused request used and the fallback model doesn't accept. Remove those fields and resend with the same token.

```text
fallback_credit_token: cannot be combined with `fallbacks`
```

The retry sets the `fallbacks` parameter alongside the token, and the two can't go together. Remove `fallbacks` from the retry.